**My Go function ran. How does Claude get the answer?**

*I'm new to tool use on the Claude API. Claude asked for my `add` tool, my Go code computed the sum, and now I'm holding a string. What do I send back?*

Send a `tool_result` block inside a user message. In the Anthropic Go SDK, `anthropic.NewToolResultBlock(id, content, isError)` builds the block. The first argument is the ID of the tool call you are answering (`block.ID` on the `tool_use` block), the second is your output, and the third marks whether it is an error. `anthropic.NewUserMessage(blocks...)` is variadic, so all results from one response go into a single user turn.

```go
toolResults := []anthropic.ContentBlockParamUnion{}
// for each tool_use block:
toolResults = append(toolResults,
    anthropic.NewToolResultBlock(block.ID, result, false))
// after handling all blocks:
messages = append(messages, anthropic.NewUserMessage(toolResults...))
```